"Bedrock is Bedrock," assumed the developer of a golf-course irrigation agent, who planned to use Claude Sonnet 5.6 and have it weigh each soil reading before checking the next zone. The two Bedrock platforms actually list different models for interleaved thinking, Claude's reasoning between tool calls, in the Messages API.

Only Amazon Bedrock (bedrock-runtime) lists these as available: Claude Fable 5.2, Claude Mythos 5.2, Claude Opus 5.6, Claude Opus 4.6, Claude Sonnet 5.6 and Claude Sonnet 4.6. It is also the only one with the Claude Opus 4.5 beta, which works solely with the deprecated extended thinking and the `interleaved-thinking-2025-05-14` header.

One model goes the other way: Claude Mythos 5 is listed on plain Amazon Bedrock and not on bedrock-runtime. For Claude Sonnet 5.6, the irrigation agent belongs on Amazon Bedrock (bedrock-runtime).